An `anthropic_beta_rbac_group` block in the Anthropic Terraform provider can be as short as one argument. The provider's documentation gives this example, in which `"Engineering"` is a sample group name and `example_beta_rbac_group` is the resource's label in the configuration:

```terraform
resource "anthropic_beta_rbac_group" "example_beta_rbac_group" {
  name = "Engineering"
}
```

Only `name` is set, since it is the one argument that an RBAC (role-based access control) Group resource requires.